Rafael is building a Claude Code plugin that talks to a weather service. Each user needs to supply a home city and a personal access token, and he doesn't want to write a page of manual setup steps for them.

Claude Code 2.1.83 made plugin options, declared under `manifest.userConfig`, available externally. A plugin can now prompt the user for configuration at the moment it is enabled, so Rafael's plugin can ask for the city and the token right then.

For the token, he marks the option `sensitive: true`. Values marked this way are stored differently depending on the operating system: in the keychain on macOS, and in a protected credentials file on other platforms. The city needs no such flag.